A Claude plugin that covers many Zoom products needs one place that decides which skill handles a query. In the partner-built Zoom plugin, published in Anthropic's knowledge-work-plugins repository on GitHub, that routing and orchestration role goes to the `zoom-general` skill. Claude is told to keep product-specific logic out of it whenever a specialized skill exists for the job, so OAuth design, for instance, is handed to `zoom-oauth`. These instructions come from a reference file of `zoom-general` titled the Query Routing Playbook.